**`aud_tenant` on a `wag` credential**

`aud_tenant`, short for "audience tenant", is an optional field on a `wag` credential (workload authorization grant, beta) in Claude Managed Agents. The audience is the authorization server that receives the grant, and the tenant is your account there. One authorization server often serves many accounts, and your issuer URL is the same for all of yours, so this field lets the server issue the token for the correct account. Java and PHP call it `audTenant`; C# and Go call it `AudTenant`. An `auth` object with the field set:

```json
{
  "type": "wag",
  "mcp_server_url": "https://mcp.example.com/mcp",
  "aud_tenant": "acme-prod"
}
```